**I was under the impression that Cowork activity is invisible to the Compliance API. Is that right?**

Not on Enterprise. For Claude Enterprise organizations where Chat and Cowork are separate options, the Compliance API captures Cowork sessions run via Claude, Claude Desktop, and Claude Mobile. The coverage is stated for Enterprise plans, so don't assume it for a Team plan. Cowork sessions run either in the cloud, on Anthropic's infrastructure, or locally, on the user's computer. Enterprise admins can also retrieve the conversation content of local sessions through the Compliance API, though deletion endpoints for local sessions aren't available yet.